**One stop reason never reaches the console**

While the background deploy still owes its result, the turn remains unfinished even if the session reports that it is idle. The Python async tools tutorial program for Claude Managed Agents (beta) therefore prints nothing in that case and goes on reading events. For every other stop reason in a `session.status_idle` event, `end_turn` or not, it prints `Session idle:` plus the reason and exits the loop. The exception that is skipped is `requires_action`:

```python
if event.stop_reason.type != "requires_action":
```